The `sshHost` value in an `sshConfigs` entry names the host for a saved Claude Desktop SSH connection, and it can also set the login name. With a `user@` prefix on the value, Desktop logs in as that username. Without the prefix, Desktop uses the host's `User` value in each user's `~/.ssh/config`. If that isn't set, it uses the person's local username. `sshConfigs` is a key in Claude Code's managed settings, and this setup is for users who sign in to Desktop with a Claude account.